The README of Anthropic's Finance & Accounting plugin suggests four kinds of system to connect. An ERP or accounting system (e.g., NetSuite, SAP) supplies trial balances, subledger data and journal entries. A data warehouse (e.g., Snowflake, BigQuery) serves financial queries, variance analysis and historical comparisons. Spreadsheet tools (e.g., Google Sheets, Excel) are for workpaper generation, reconciliation templates and financial model updates. A business intelligence (BI) platform (e.g., Tableau, Looker) provides dashboards, KPIs and trend data for variance explanations.